A "not found" result for a model isn't a verdict on zero data retention (ZDR) when you prepare an Amazon Bedrock account for end customers. It leaves the question open until you have set the retention mode to `none` and tried the model with a real request. Keep a list of these models so that you can test each one at that point. The lookup of a model's `allowed_modes` is available on the `bedrock-mantle` endpoint alone, so one possible explanation for the miss is that Amazon Bedrock serves the model only through `bedrock-runtime`.